**Waiting for new events versus fetching a page**

A developer who expects the paginated event list of a Claude Managed Agents session to hold the request open until something new happens will be surprised: that call is not a long-poll and comes back at once. Staying connected and receiving events in real time requires the Server-Sent Events connection, which is long-lived and sustained by heartbeats that the server sends periodically. That connection is `GET /v1/sessions/{id}/events/stream`, while the instant, page-based call is `GET /v1/sessions/{id}/events`.